**Looks like the CA we rely on shows as revoked after our Claude Enterprise MCP tunnel token leak. Do we jump straight to fixing it?**

First confirm that nothing on the tunnel's page is unknown, meaning used by no cluster or host and recognized by no Owner. The Owner follows only the first case that applies, and an unknown certificate or token comes first and leads to the compromised MCP tunnel response. If nothing is unknown, handle your revoked certificate authority (CA); calls fail until it is replaced. When the leaked credential was a connect token, have new connect tokens deployed first. Then the Owner asks the engineer to follow the "If the CA was revoked" procedure.